Three offers is the maximum once a month's books are closed, and an offer the owner has already declined in the session does not come back. The candidates are `cash-flow-snapshot` ("Cash forecast"), `report-builder` ("Build me a report") and `/tax-prep` ("Taxes"). Because its calculations are US federal, the tax option is reserved for businesses whose Country is US, and it is meant for when a quarter or year end approaches. A one-line statement of what closed and what remains open comes first. This is Step 9 of month-end-prep in Anthropic's Small Business plugin.